Gareth's league-standings widget always prints "Saved!" after the export click, even when players cancel. The widget is an MCP App, an interactive UI that an MCP server renders in Claude, and he wants its message to match what happened.

The result of `app.downloadFile` (`@modelcontextprotocol/ext-apps` 1.1.2 or later) carries `isError`. A value of `false` means Claude started the download, and `true` means the app should tell the user that the download didn't finish. If the promise rejects, no result arrives, so the app catches the error and reads its message and `code` to find the cause. In this TypeScript, `contents` holds the files:

```ts
let message = "Download started.";
try {
  const { isError } = await app.downloadFile({ contents });
  if (isError) {
    message = "The download didn't finish.";
  }
} catch {
  message = "The download couldn't be confirmed.";
}
```

After a timeout rejection the dialog can still work, so Gareth doesn't claim that nothing was saved.